An assessment editor has learned that she cannot proofread her own quiz questions fairly, because she always sees the answer she had in mind. She is curious how an AI that writes both the questions and the key could get an unbiased second look.

Anthropic's k12-check-for-understanding skill, which writes short formative math checks for teachers, handles this with a subagent, a separate agent that Claude can hand work to. If one is available, the skill tells Claude to give it only the student handout, with no key, no teacher guide and no context. The subagent is asked to answer each item and to report every choice it can defend.

Everything else is withheld because, in the skill's words, "a fresh reader cannot rationalize toward the answer you meant." The step is conditional on a subagent being available.